Gabriel maintains onboarding material for new sales hires in a Claude project. Before pruning it, he wants to learn which documents people open, and his hallway poll produced only shrugs. He asks the company's platform engineer for help.

The engineer turns to the Compliance API activity feed, where viewing a document in a Claude project is recorded as `claude_project_document_viewed` (object `ClaudeProjectDocumentViewed`):

```
GET /v1/compliance/activities?activity_types[]=claude_project_document_viewed
```

Two fields identify what was viewed, and both are required: `claude_project_document_id`, the tagged ID of the document such as "claude_proj_doc_01HX...", and `claude_project_id`. She keeps the records for Gabriel's project and tallies them per document ID. The `filename` field is optional and nullable, so she uses it as a display label where present and never as the grouping key. To get a full tally she pages until `has_more` is `false`.